**Sensitivity Label Blocking in Claude Enterprise**

Sensitivity label blocking is a Claude feature that keeps Claude from reading files and email according to the Microsoft Purview sensitivity labels they carry. Anthropic announced its general availability on the Enterprise plan in a Claude changelog entry titled "Block files and email by sensitivity label, now generally available."

The organization decides which Purview labels to block. After that choice, Claude won't read files and email with those labels in the Microsoft 365 connector. The same holds in Claude for Word, Excel, PowerPoint, and Outlook, provided that members sign in with an account in the organization's Claude organization.

Anthropic qualifies this protection directly. In its words, label blocking "is a best-effort filter that depends on the labels Microsoft reports." Some files and some surfaces fall outside its coverage, and for that reason Anthropic says the setting shouldn't replace an organization's own access controls.

General availability on Enterprise also doesn't mean that every organization on the plan can use the feature. It isn't available to some organizations, and those that have enabled HIPAA are among them. Anthropic's Help Center article on the feature explains who can't use it, what isn't checked, and how setup works.